The ad-manager skill in Anthropic's Small Business plugin notes that currency symbols and thousands separators in ad CSV exports arrive as text, so Claude strips them before doing arithmetic. It also covers missing columns: Claude names what is absent and then offers the export setting that would include it. The skill's sample wording is "This export has spend and clicks but no conversion column, so I can tell you what traffic cost and nothing about what it produced."